`system`, `tools`, and the messages ahead of the failing thinking block are where debugging starts for the Claude API's 400 error "The block is bound to a different conversation." Compare each of them, as sent in the rejected request, against what was sent when the model produced that block. To keep new conversations from hitting the same error, make the history append-only, so that messages are added at the end and earlier content is left unedited.